On her first week at a veterinary telehealth startup, a backend engineer finds an ID starting with `env_` in a config file and has no idea what it points to, or what other setups the previous developer created for the triage agent.

Claude Managed Agents, which the Anthropic Java SDK exposes under `client.beta()`, can answer both questions. An environment is the configuration that sessions are created against, such as its name and networking rules. One call returns the environments, and another fetches a single one by ID:

```java
var client = AnthropicOkHttpClient.fromEnv();

// List environments
var environments = client.beta().environments().list();

// Retrieve a specific environment
var env = client.beta().environments().retrieve(environment.id());
```

She runs `list()` to see what exists. For the mystery value, she passes the `env_` ID from the config file to `retrieve(...)` in the place of `environment.id()`.